D&B Digital Audiences, the Dun & Bradstreet plugin for discovering audience segments in Claude, provides five tools. Four of them have names that begin with `atportal_taxonomy_search`, and the fifth is `atportal_user_profile`. The Claude marketplace listing gives them as follows:

```
atportal_taxonomy_search_download
atportal_taxonomy_search_download_status
atportal_taxonomy_search_request
atportal_taxonomy_search_status
atportal_user_profile
```

Every one of the five names starts with the prefix `atportal_`.